An agent's test set can keep growing once the agent is running in production. One way to grow it is to take a sample of production runs, look for failures that are new, and convert each of them into a test case. Alexander Bricken recommends this practice in "Don't let infrastructure slow down your agent build," published by Anthropic on December 14, 2026 as part of its Notes from the Field series.